**How can I test that a customer's token really is restricted?**

*I'd like proof that a Linked billing access token is confined to its customer before I trust it in a sandbox. What should I try?*

Run two negative tests, each with a specific expected error.

1. **Name a different user profile.** A user profile is the record on your side that a customer's Claude organization is connected to. Send a request with the customer's token that names another of your profiles. Expect `400 invalid_request_error`.
2. **Reuse an old access token.** Refresh the tokens, wait a few minutes, and send a request with the previous access token. Expect `401 authentication_error`.

Both behaviors belong to Claude Platform OAuth, which is in beta.